Building a click-through prototype with traditional design tools involves drawing each state of each screen and connecting them all manually, as Anthropic designer Nate Parrott points out. His internal tool worked differently: a designer supplied the assets, asked Claude to make them work, and received an artifact with a link, shareable like a document. Product designers at Anthropic adopted it right away for interactive prototypes once he shared it, and it became Claude Design.